**Q: My harness drops a handoff note into the conversation right after tool results, and Claude Opus 5.6 sometimes carries on as if it weren't there. What am I missing?**

An introduction. When a decision or a handoff note comes after tool results, Claude Opus 5.6 might ignore it unless the text begins with a line that introduces it. Put that line first and the content of the note below it. The wording is yours to choose, for example:

```text
Here is a handoff note for the next step of this task.
The tests pass on release-2. Continue with the remaining files.
```

The same applies to decisions you pass along after tool results. This guidance on the Claude API is specific to Claude Opus 5.6.